A beekeeping supply shop is building a reorder assistant that talks to the shop's own stock-tool server, which requires a login. The developer's draft squeezes the access token into the same JSON block as the server address.

Claude Managed Agents (beta, header `anthropic-beta: managed-agents-2026-04-01`) keeps those two things apart. The tool server is connected as an MCP server, and the agent's `mcp_servers` declaration describes it by `type`, `name` and `url`, with no auth. The credentials for that URL go in a vault, a separate credential store, which each session attaches through `vault_ids`.

Over raw HTTP, the server entry goes in the body of `POST /v1/agents`:

```json
"mcp_servers": [
  { "type": "url", "name": "my-tools", "url": "https://my-mcp-server.example.com/sse" }
]
```

The vault reference goes in the body of `POST /v1/sessions`:

```json
"vault_ids": ["vlt_abc123"]
```

The developer removes the token from the agent draft, stores it in a vault, and passes that vault's ID when starting a session.